**When `cost` is missing because the usage ledger is unreadable**

The status line program in Claude Desktop on third-party (3P), whose first printed line shows above the message box, sometimes receives input with no `cost` field. One reason is a failed read of the usage ledger, where the device keeps its cost estimates. No repair is needed when the field returns after a later turn finishes or the app gets focus again. This case is logged with its cause in `main.log`, in a `sessionStatusLine` entry saying `runs without the session's cost`.